**`notifications/progress` and request-ID correlation in SEP-2575**

`notifications/progress` is a server-to-client notification in the Model Context Protocol (MCP) that belongs to one particular request. Under SEP-2575, a Final proposal created 2025-06-18, it is associated with that request through the originating request's ID. This is the same correlation pattern that the proposal sets for `subscriptions/listen`, where each subscription notification carries the ID of the listen request that opened it. The pattern extends to other server-to-client notifications that must be tied to a specific request. SEP-2575 is a historical record, and the current MCP specification is authoritative.